**Q: I've been reading our federation rules through Terraform and keep seeing a `claims` map under `match`. What does it check, and does it handle a claim that's a number or a boolean?**

It handles strings only. In the Anthropic Terraform provider's `anthropic_federation_rules` data source, `match.claims` is a Map of String containing `{claim: value}` pairs. Each pair is an exact match against a top-level claim of the verified JWT (JSON Web Token), and only string-valued claims can be matched this way.

Non-string claims are the job of the sibling field `match.condition`. That field is a CEL expression over the claims, meant for logic the structural fields can't express, and it must evaluate to a boolean. If a rule populates both `claims` and `condition`, both must pass.